One eval transcript from a Claude-powered real-estate listing writer is memorably bad: it describes a studio as a family home. The developer wants to paste that listing into the prompt and restructure everything around preventing a repeat.

Rewriting a whole prompt around a pattern seen in a single failure is the most common way to make the score go down during hill-climbing, the loop of changing an app and rerunning a fixed eval. A proposed change should meet three conditions. It cites the traces, meaning the run transcripts, that motivate it. It describes the failing behavior instead of pasting the failures' content into the prompt. Its size matches how many cases show that behavior.

He searches the train traces for other listings that misstate a property's size. Any edit he makes names that behavior in general terms and is scaled to the count, however vivid the studio example was.